**Q: `model.inference_geo` is unset on my `anthropic_beta_bedrock_agent`. What is it, and what happens now?**

`model.inference_geo` is a string that gives the geographic region for model inference. When it is unset, requests fall through to the workspace's `default_inference_geo`.

In the Anthropic Terraform provider's `anthropic_beta_bedrock_agent` resource, which manages a Managed Agents agent on Amazon Bedrock, the attribute is read-only, so it is not something to write in the configuration. The `model` block takes a required `id` and an optional `effort`. The `id` is an inference profile ID such as `us.anthropic.claude-sonnet-5-5`, and its prefix, such as `us.`, `eu.` or `global.`, decides where the model runs.